**Q: Ticket Tailor plugin for Claude: which tools handle event occurrences?**

Five tools with "occurrence" in their names appear on the Ticket Tailor plugin's listing in the Claude marketplace. Three of them change data: `event_occurrence_create`, `event_occurrence_update` and `event_occurrence_delete`. The other two retrieve it: `event_occurrence_by_id_get`, which by its name fetches one occurrence by ID, and `event_occurrences_get`, which is named in the plural. Watch the spelling, because `event_occurrences_get` is the only one of the five with the plural "occurrences". These tools are listed separately from the event series tools, such as `event_series_create`, and from `event_by_id_get`.